**Don't mark a project file deleted too soon**

A sync job remembers a file from yesterday's run, requests it today, and is told that it isn't found. Before flagging the file as removed, the job should check the project's kind. In claude.ai's new projects experience, saving a file replaces its ID, after which the Claude Enterprise Compliance API returns 404 for the previous value even though the file can still exist. The way to find the current ID is another call to List project attachments.